The **Claude's connectors** tab in Claude Tag applies a broad default to new services. The first credential added there for a service, Gong for example, is on in every workspace and channel as soon as it is saved. An admin who wants the connector available in fewer places should work out where it applies before clicking **Connect**, which is the step that saves it.